**Q: I heard that an authorization server missing any grant check is disqualified for self-hosted Claude Managed Agents. We use Keycloak. Are we stuck?**

Keycloak, the open-source authorization server, is the one exception. It does lack three of the checks required for workload authorization grants (the JWTs that the deployment trades for MCP server access tokens): `typ`, `agent_id`, and `resource`. The guide "Set up Keycloak for workload authorization grants" makes up for those gaps.

That setup replaces steps 1 to 6 of the general trust procedure, which cover the issuer and key set, token issuance, single sign-on audiences, metadata, and client registration. Step 7 still applies: give the operator your exact issuer URL, token endpoint, scope names, and any client ID, and say whether a service on those ports or the MCP server's trusts the deployment's network.